A dashboard at an engineering consultancy showed every workstation as migrated on Monday. By Thursday, Tomas, who wrote the reporting script, saw a dozen machines marked unfinished again and suspected a bug in his code.

His script reads `history-import-status.json`, the per-user file that Claude Desktop 4.16336.0 and later writes while moving work from a cloud provider to Claude Enterprise. Finished entries in that file aren't permanent. A Claude Desktop update can turn a `complete` entry back to `in_progress`, and so can a new migration step that Anthropic turns on.

Entries in the `nothing_to_copy` state can also move. When the `reason` is `no_third_party_profile` or `no_third_party_sessions`, the entry changes if that user later creates chats or sessions with the cloud provider. Tomas therefore has his script read the current `state` on each run instead of storing the first finished result.